**I assumed that if subagents are turned on for my Managed Agents session, workflow runs are covered by that same setting. Right?**

They are reported separately. In the beta Managed Agents API, a session's `multiagent_20261001` configuration has three members: `advisor`, `subagents` and `workflows`. Spawning session threads is described by `subagents`, while starting workflow runs is described by `workflows`.

When `workflows` is `type: "enabled"`, the agent can start workflow runs. Its `inline_agents` field then says whether a run's plan can define inline agents (which are not saved), and its `predefined_agents` array lists the saved agents that a run's plan can use. When it reads `{"type": "disabled"}`, the agent cannot start workflow runs. You find all of this at `agent.multiagent.workflows` in the session object returned by `POST /v1/sessions`.